**Q: The list gives me company marketplaces and people's personal ones together. How do I spot the company-owned ones?**

Check the `owner` object. In a response from List Plugin Marketplaces (`GET /v1/organizations/plugin_marketplaces`, a beta Claude Plugins API endpoint for Claude Enterprise organizations without HIPAA readiness enabled), an organization-owned marketplace has `"owner": {"type": "organization"}`. These fields come from an example marketplace:

```json
{
  "name": "engineering-tools",
  "default_installation_preference": "auto_install",
  "owner": {
    "type": "organization"
  }
}
```

`default_installation_preference` is the organization-wide setting given to each Plugin in the marketplace that has no setting of its own, here `auto_install`. It is null for a member's personal marketplace. To fetch only the organization's marketplaces, add the query parameter `owner_type=organization`.